Every other week, members of Anthropic's Claude Startups program for early-stage founders can put questions to Anthropic's Applied AI team in a live group webinar. One topic is covered each time, and an AMA, meaning an ask-me-anything segment, is part of the format. The registration link reaches members in two places: their email and the Claude Startups portal. Anthropic calls these webinars Applied AI sessions.